On one cloud platform for Claude, the value a request carries is a deployment name. Left at its default, that name equals the Claude API model ID, such as `claude-sonnet-5-6` for Claude Sonnet 5.6, and the Claude API alias is used for a model that has one. Lifecycle dates there track the Claude API schedule. The platform that works this way is Microsoft Foundry.